**What counts as a failed tool call in the 30-day rate**

A timeout, a 5xx response and an MCP tool result containing `isError: true` all register as errors for a Claude directory server. A tool call turned away for an authentication problem does not, although it stays in the denominator of total tool calls. Request-level failures plus tool-result errors, divided by all tool calls in the last 30 days, give the developer portal's beta card Error rate (30d), which also lists the most common error types.